Two concerns weighed against long deprecation commitments for Model Context Protocol (MCP) features. The agentic space was changing fast, which made maintainers reluctant to promise longer windows, and SDK maintainers might be burdened even by the "one year supported plus one year deprecation" model that was floated. Both points were raised at the MCP maintainer meeting in NYC on March 31, 2026, as reported in SEP-2596, the Specification Feature Lifecycle and Deprecation Policy, which kept a twelve-month floor because removal is not automatic.